# Worked example: an agent host returns after a week offline

A background agent watches repository pushes through an MCP server that supports MCP Events (`io.modelcontextprotocol/events`, a Beta extension). Its host is shut down for seven days and then started again.

**Finding the subscriptions.** The host cannot ask the server what it was subscribed to, because MCP Events defines no server method for listing subscriptions. The client owns that list. It reads its own record and resubscribes, which it is free to do, since a client can rebuild server-side state at any time.

**Resuming.** For each subscription the host has a stored cursor. It does not interpret the value: a cursor is an opaque position in the event stream, defined by the server. The server's author followed the recommended practice and encoded the upstream position in the cursor, so the server can tell where the host left off.

**What is guaranteed.** Cursors make delivery at-least-once when the upstream is durable and the client resumes from its last cursor. Assuming the upstream here is durable, both conditions hold.

**Limiting the backlog.** This agent only cares about recent pushes, so a week of replay is unwanted. The host passes `maxAgeMs` along with the stale cursor and gets a bounded replay, such as the last five minutes at most.

**Handling repeats.** One of the replayed pushes was already processed. The server uses the upstream system's stable event ID as `eventId`, so the host sees a familiar ID and discards the event.